"A link to a changed file" is a cause of a skipped `REVIEW.md` in Claude Code's Code Review. It applies when `REVIEW.md`, the repository's review instructions, links to a file or folder that the pull request changes and the review couldn't leave out only the lines with that link. The fix is to write the rule in `REVIEW.md` itself. The **Claude Code Review** check run reports the skip with "they link to a file this pull request modifies, or carry more links than the review checks".